`claims` is the subagent that the support-desk as-tool plan (2026-10-09) in Anthropic's single-agent-loop-kit left as it is: flagged, not edited, with its handoff in place. In the example's scenario it is run by Harbor Mutual, an outside insurer, and it must hold the conversation with the customer itself over several turns. The plan asks Harbor Mutual to confirm the requirement that the claim record be the customer's own conversation with its agent, because it appears only as a code comment at `subagents.py:67-70`, not as a contract that can be read.